Usage, found in a Claude Security project's settings, shows what that project has cost for the month to date and per day. It is the tracking side of cost management for Claude Security, the codebase vulnerability scanner in beta on Enterprise plans, which is charged at direct token cost. For the control side, Claude Security can be given its own separate spend limit.